Picture sandbox code that tries to delete a memory through the Claude API while running in a `limited` Claude Managed Agents cloud sandbox (beta header `managed-agents-2026-04-01`). That is a request that makes a change, a category spanning memory stores, memories, and memory versions, and such calls should be made from outside the sandbox. Unless the rejection is due to another organization owning the key, the response is a 403 beginning `Requests sent from a sandbox with restricted network access are not allowed to create, change or delete memory stores or memories.`